**Q: Harmless to leave the package manager toggle on "just in case"?**

No. In a `limited` Claude Managed Agents (beta) cloud environment, setting `allow_package_managers` (Java, PHP: `allowPackageManagers`; C#, Go: `AllowPackageManagers`) to `true` opens the package manager hosts to sandbox code. Those include every repository and path on `github.com`, `gitlab.com`, and `bitbucket.org`. Anyone can publish content there, and code in the sandbox can upload files there.

The recommended value is `false`. One exception exists: if the environment's `packages` (C#, Go: `Packages`) setting lists packages, it requires `true`. An agent that installs packages only while running should get its registry hosts through `allowed_hosts` instead.